`Mcp-Method` is an HTTP header defined by SEP-2243, the Model Context Protocol (MCP) proposal on header standardization for the Streamable HTTP transport (created 2026-02-04, status Final). It mirrors the JSON-RPC `method` field, and the proposal requires it on notifications as well as requests:

```http
POST /mcp HTTP/1.1
Content-Type: application/json
Mcp-Session-Id: 1f3a4b5c-6d7e-8f9a-0b1c-2d3e4f5a6b7c
Mcp-Method: notifications/initialized

{
  "jsonrpc": "2.0",
  "method": "notifications/initialized"
}
```

SEP-2243 is preserved as a historical record of the accepted design; the current MCP specification holds the authoritative requirements.